Two requests to the same Claude model can finish at different speeds, because prompt length, output length and thinking effort all affect response time. For choosing between models, Anthropic publishes a relative label instead of a fixed duration. Claude Mythos 5.2 is labeled Moderate, as are Claude Fable 5.2 and Claude Opus 5.6, while Claude Sonnet 5.6 is Fast and Claude Haiku 5.5 is Fastest. This label is called comparative latency, and it is relative to the current lineup.